Handing over to a new hire, the platform lead at a trade-show lead-capture company is asked what remains in the storage move. The old bucket's Safety Cases, the possible-misuse reports from automated review, have all been answered and closed.

The company uses Enterprise Frontier Safeguards (EFS, in beta) on Claude Models on Google Cloud (Google managed), where retained prompts and responses go to a Cloud Storage bucket in its own project. With the cases closed, three steps set up the replacement:

1. Add a second module block and output to `main.tf` under new names, then run the Terraform commands again.
2. Set up the new bucket's notifications.
3. Sign in as an admin and save the new bucket.

The old bucket stays. It must be kept working until it expires, since Anthropic still needs it for the data already stored there.